**The `reply` tool handler and the `PermissionRequestSchema` handler**

The `reply` tool handler and the `PermissionRequestSchema` notification handler are the two outbound paths in `webhook.ts`, an example TypeScript channel for Claude Code. A channel is an MCP server that pushes events into a session (research preview; Team and Enterprise organizations must enable it). Claude calls `reply` when it has a conversational response to send. The notification handler has a different caller: Claude Code itself, not Claude, triggers it when a permission dialog opens.

```ts
// called by Claude
mcp.setRequestHandler(CallToolRequestSchema, async req => {
  if (req.params.name === 'reply') {
    const { chat_id, text } = req.params.arguments as { chat_id: string; text: string }
    send(`Reply to ${chat_id}: ${text}`)
    return { content: [{ type: 'text', text: 'sent' }] }
  }
  throw new Error(`unknown tool: ${req.params.name}`)
})

// called by Claude Code
mcp.setNotificationHandler(PermissionRequestSchema, async ({ params }) => {
  send(
    `Claude wants to run ${params.tool_name}: ${params.description}\n` +
    `${params.input_preview}\n\n` +
    `Reply "yes ${params.request_id}" or "no ${params.request_id}"`,
  )
})
```